Where does the value for `tool_use_id` come from? A developer returning tool output to the Claude API does not make it up. It is copied from the unique `id` that arrived in Claude's response, next to the name of the requested tool and its structured arguments in `input`. The application executes the tool with those arguments and sends back a `tool_result` block holding the matching identifier. The content block that supplied the name, `id` and `input` has the type `tool_use`.